**Q: I'm new to building Zoom integrations with Claude. Does the Zoom plugin have anything on setting up a place to test before I go live?**

Yes. The Zoom plugin, which sits in the `partner-built` folder of Anthropic's knowledge-work-plugins GitHub repository, includes a guide titled "Testing & Development Environment." Its purpose is setting up development and testing environments for Zoom integrations. The overview names four options that Zoom provides: development app credentials kept separate from production, test accounts, local webhook testing tools and SDK sandbox modes.

Two of the plugin's skills are listed as needed for this work. The **general** skill handles app configuration, and the **webhooks** skill handles webhook testing. The file itself is at `partner-built/zoom-plugin/skills/general/use-cases/testing-development.md`.